A `BetaDeletedExternalStorage` value is what the Anthropic Rust SDK hands back after an organization's external storage entry is deleted with a DELETE on `/v1/organizations/external_storage/{external_storage_id}`. Activating an entry is a separate request, a POST to that path with `/activate` appended, and its awaited result is a `BetaExternalStorage`. Both operations are beta methods of `client.beta().organization().external_storage()`, named `delete` and `activate`.

```text
delete(ExternalStorageDeleteParams)      -> BetaDeletedExternalStorage
activate(ExternalStorageActivateParams)  -> BetaExternalStorage
```